**Why is `fileSize` undefined on some of my sessions? I expected every session to report a size.**

Not every session does. In the TypeScript Agent SDK, `fileSize` on `SDKSessionInfo`, the metadata type returned by `listSessions()` and `getSessionInfo()`, is typed `number | undefined`. It reports the size of the session file in bytes, and it is filled in only for local JSONL storage. For a session that isn't stored that way, the field is `undefined`, so guard against that before you use the number:

```typescript
import { listSessions } from "@anthropic-ai/claude-agent-sdk";

const sessions = await listSessions({ dir: "/path/to/project" });

for (const session of sessions) {
  if (session.fileSize !== undefined) {
    console.log(`${session.sessionId}: ${session.fileSize} bytes`);
  }
}
```